A subtitle-translation service sends dozens of requests in parallel for a film studio. The studio limited the service to $200 a month, and its month-end total is somewhat above $200. The studio asks whether the limit is broken.

It is working as designed. The service bills the studio through Linked billing, a beta Claude Platform OAuth feature in which the customer's Claude organization pays for an app's Claude API usage. The limit is the app's spend cap, a monthly US dollar amount. The request that crosses the cap is still served, and requests that are already running finish. Later ones are refused with `linked_organization_spend_limit_reached`. The total can thus land above the cap, and the excess grows when many requests run at once, as they do in this service. The developer's help text should state that spend can end above the cap.